Reliable tool use, context management, writing and running code, and computer use are among the capabilities that used to need heavy scaffolding. Over the course of the preceding year, they moved into the model itself. That account comes from the description of a Code w/ Claude 2026 session, whose opening words are "Over the last year, capabilities that used to require heavy scaffolding have moved into the model." The session it describes is called "The expanding toolkit."